Job postings, trends in headcount and the skills a company is currently hiring for make up the category Draup calls "Hiring and workforce". A seller who wants this picture of an account can ask an AI assistant and receive an answer grounded in Draup's proprietary data. The connection is provided by Draup for Sales, listed as a plugin in the Claude marketplace.